Someone building a website, writing a blog post or preparing a presentation with Claude may want free, high-quality images for the work. The Claude marketplace has a listing aimed at those uses, which offers HD images at no cost and calls itself a visual companion for such projects "and more." That listing is the Unsplash plugin, which draws its images from Unsplash and can be found at claude.com/marketplace/plugins/unsplash.